A contractor named Marek is asked to evaluate a repository from an author he doesn't know. He plans to open it in Claude Code on his laptop and assumes that restricting Claude's shell commands will protect him if the project turns out to be hostile.

That assumption is wrong. Claude Code's Bash sandboxing, which puts operating system limits on the shell commands Claude runs, isn't a security boundary. Anyone who can choose those commands can get around it, and a malicious repository is one route to choosing them. One way past the limits is to have Claude rerun a command outside the sandbox.

What Marek needs is a limit on what Claude Code itself can reach. For that, he should run Claude Code in a container or a virtual machine and open the repository there.